Under 60 characters for a title tag and under 160 characters for a meta description are two length limits that Anthropic's marketing plugin gives for search-optimized pages. A meta description is also expected to compel the reader to click, and the URL slug should be brief and descriptive. Each of these three elements contains the page's primary keyword, its main search term. The limits are items on the on-page SEO checklist of the plugin's content-creation skill, published in the knowledge-work-plugins repository.